**Which fields belong in an orchard's settings form?**

For an apple orchard's cold-store software, a developer is building a settings screen that generates the tool declaration for a Claude agent that clicks through the desktop. She needs to know which fields to mark mandatory.

Only one is. The computer use toolset's entry in the `tools` array requires `type` and nothing else:

```json
{ "type": "computer_toolset_20260801" }
```

That line alone gives Claude 17 member tools, including `screenshot`, `left_click` and `zoom`, and her application executes each call. Three more parameters are optional:

- `configs` holds settings for individual members, keyed by member name.
- `cache_control` places a prompt caching breakpoint at the toolset definition.
- `allowed_callers` accepts a single value, `["direct"]`, so the form needs no dropdown for it.

The toolset isn't currently available in Claude Managed Agents.